**Both preinstalled programs need an accepted version**

The remote server and Claude Code, the two programs preinstalled on an SSH host for use with `sshHostProgramsPreinstalled`, must each be present in a version that the device's Claude Desktop accepts. Having just one of the two is not enough. Without an accepted version of both, the device can't connect to the host, and it also can't reach work that is already running there.